A veterinary appointment service discovers that its debug logs captured the signed token its server presents when pet owners log in with their Claude accounts. The team wants to know how much damage a leaked token could do.

That token is a client assertion: the JWT that an identity provider issues to the back end of a confidential client for signing in with Claude (a Beta Service), proving to `auth.claude.com` that a request comes from the app. Whoever intercepts one can use it until it expires, so its lifetime is the window of exposure.

The team should have its identity provider issue assertions with a short lifetime. There is also a ceiling: the lifetime has to fit within the issuer's maximum lifetime, which defaults to 1 hour.